Loops, constants and macros are metaprogramming features available to Fastly developers through a transpiler that produces VCL code. Fastly's plugin in the Claude plugin marketplace, the Fastly Agent Toolkit, includes a skill that gives a coding agent reference documentation on this transpiler, which goes by the name XVCL.